**Practice problem: which of three companies can use one EFS user profile?**

*Problem.* Three companies want a single user profile to cover their whole application for Enterprise Frontier Safeguards (EFS). Decide what each should do.

- **Company A** builds on Claude Platform, answers No to the EFS question about its end users, and holds the key and bucket.
- **Company B** gives the same answer and holds its key and bucket, but uses Claude Platform on AWS.
- **Company C** is on Claude Platform and answers No. It has an approved whole-application profile and would like to use it with a second key and bucket as well.

*Solution.*

**A** meets both conditions on the platform for which the path exists. One user profile covers its application, and it skips the eligibility check and the eligibility mark. It still needs that profile approved for the whole application.

**B** should pause. The similar name can mislead: the whole-application path is for Claude Platform, whereas Claude Platform on AWS is a cloud platform. Company B asks its account team before it creates any user profiles, as any customer on a cloud platform would.

**C** shouldn't go ahead with the plan. A whole-application profile is to be used only with the key and bucket that the company holds for this path, so it stays off the second pair.

*Extension.* Had Company A answered Yes, or not held the key and bucket, the path's conditions wouldn't be met, since it requires both together.